**Design note: one `tools` array for screen control and strict custom tools on Claude Opus 5.6**

*Context.* A QA agent on Claude Opus 5 combines computer use with 30 custom tools. Only 20 could be strict (`strict: true`, which holds a tool's input to its schema), the per-request ceiling on Claude 5.5 and earlier models.

*Computer use entry.* Claude Opus 5.6 accepts only the toolset. Versions such as `computer_20251124` or `computer_20250124` get a 400 error, whose Claude API text begins `'claude-opus-5-6' does not support tool types:` and names the type. We drop the `computer-use-2025-11-24` beta header, leave `client.beta.messages.create`, and omit `name`, `display_width_px` and `display_height_px`:

```python
client.messages.create(
    model="claude-opus-5-6",
    max_tokens=4096,
    tools=[{"type": "computer_toolset_20260801"}]
    + [{**tool, "strict": True} for tool in custom_tools],
    messages=messages,
)
```

*Custom tools.* The new ceiling is 256 strict tools, and the limits on optional and union-type parameters are lifted, so all 30 can be strict. Each `input_schema` must still fit the remaining JSON Schema limitations, including `additionalProperties: false` on every object. Most keywords foreign to JSON Schema return a 400 error, so we remove them and convert each `nullable` into an `anyOf` of the original schema and `{"type": "null"}`.

*Dispatcher.* A turn can contain several computer actions, so the loop processes every `tool_use` block. It takes a computer action from the block's `name` in place of `input.action`, and echoes `toolset_name` on the matching result.

*Rollout.* Claude Opus 5.6 expects append-only conversations: when a thinking block is sent back, the API checks that the preceding tools, system prompt and messages are unchanged. A changed tool schema counts as an edit, so the revised schemas ship with new conversations wherever possible.